**Four systems, four different plugs**

At a craft brewery, tank readings, recipe files, keg tracking and the taproom calendar each live in a separate system. The developer building a brewing assistant wants one common way to hook an AI model up to all of them.

The Model Context Protocol, abbreviated MCP, addresses that wish. It is an open protocol that standardizes how applications hand context to large language models (LLMs). The usual comparison is a USB-C port for AI applications: MCP gives AI models a single, unified way to be connected to different data sources and tools. For the brewery, the design is to connect each system through MCP instead of inventing a private format four times. If the assistant runs on the Claude API, the MCP connector, a beta feature, lets it reach MCP servers directly from the Messages API without an MCP client.